**Changing Claude's effort level mid-conversation on Amazon Bedrock**

*Asked by a developer with a mistaken assumption:* I assumed effort could never change partway through the message history on Bedrock. Someone told me otherwise. How would that work?

**Answer:** It can change, through a beta feature called per-message effort. In an InvokeModel request to Amazon Bedrock's `bedrock-runtime` endpoint, include a message with `role: "system"` and set `output_config.effort` on that message. The request must meet two conditions together:

* It sends the `mid-conversation-output-config-2026-07-01` beta.
* It targets a Claude model listed for Amazon Bedrock (`bedrock-runtime`) in the Availability information for per-message effort.

Without either one, the request can come back with a 400 error that rejects the `output_config` field on your system message.